**Integer environment variables in Claude Code 2.1.211**

Integer environment variables in Claude Code cover values such as timeouts, token budgets and retry counts. Claude Code 2.1.211 updated them to accept two additional spellings of a number. The first is scientific notation, and the second is a number written with digit separators. The changelog gives one example of each:

```
1e6
64_000
```